**Q: I already have a diligence request list. Am I right that I can hand it over in the corporate-legal setup and skip some questions?**

Yes. The cold-start-interview skill of Anthropic's corporate-legal plugin (claude-for-legal repository) tells Claude to ask M&A users first for a standard diligence request list or a prior issues memo, pasted in or shared as a file path. Claude is to extract the category structure, materiality thresholds and house format, then skip the corresponding questions.

If you share nothing, it asks how your request list is organized (by function or by document type) and what your materiality threshold for contract review is. It also asks about your usual VDR, such as Intralinks, Datasite, Box or SharePoint, and any AI-assisted review tools, such as Luminance or Kira, and what you use them for.